The Code with Claude session by Ryu Yokoji, Co-Founder and CAIO of freee, covered the guardrails that let AI fully run core operations, with accounting and payroll named as examples on the session page. It also addressed the shift of freee's customers becoming builders. Yokoji presented both topics alongside the design philosophy behind freee-mcp, which freee released as official open-source software.